**Design note: where credentials sit in a host-side custom tool for Claude Managed Agents**

Claude Managed Agents offers two sound ways for an agent to use a secret-protected, non-MCP API or CLI. In cloud environments, the first-class route is a vault credential of type `environment_variable`, which shows the agent's shell an opaque placeholder and substitutes the true secret at egress. The second route moves the authenticated call out of the container altogether. This note describes the second.

**Components.** The agent gets a custom tool whose declaration is free of credentials. In TypeScript:

```ts
tools: [{ type: 'custom', name: 'linear_graphql', input_schema: { /* query, vars */ } }]
```

The orchestrator is your process that reads the session's SSE stream. It owns the API key, token or service-account credential.

**Flow.** The agent emits `agent.custom_tool_use`. Provided the call is allowed, the orchestrator performs it using its own credentials and answers with `user.custom_tool_result`. The container receives the result and never the secret.

**Network exposure.** A common question is whether this needs an inbound endpoint, and it does not. The tool request travels down a stream that the orchestrator opened itself with its Anthropic API key. The answer travels back through `events.send()`, authenticated by the same key. Since the orchestrator is a client and not a server, no unauthenticated listener exists.

**Reach.** Linear's GraphQL API is one example. An orchestrator can wrap the `gh` CLI or a local eval script in just the same way, along with any other call that relies on authentication or binaries found on the host.